**Q: Did Docker Compose come along later than Helm chart 3 for Claude Enterprise MCP tunnels? I tend to avoid whichever option was bolted on afterward.**

They were published together. Release 3.0.0 of the Claude Enterprise MCP tunnel stack, on December 15, 2026, was the first published release of Helm chart 3 and also the first published release of the reference Docker Compose file. Publication order therefore gives you no reason to favor one over the other.

The two options target different environments. The Helm chart, named `tunnel`, deploys the stack on Kubernetes, while Docker Compose deploys it on a Linux host. Whichever you pick, verify the release before you deploy. That step is the same for Helm and for Docker Compose.